"Trust, but verify" is the third rule in Anthropic's "The Claude Code guide for startups" (Michael Segner, August 20, 2026). It holds that you can't automate a process unless you have a reliable means of monitoring and verifying the outcome, and the guide calls it the necessary corollary to Rule 2, "Automate the tedium." The guide stresses that none of the featured startups are "having agents merge to main and hoping for the best." Many of them operate in highly regulated industries and require strong governance frameworks.